**Where `input_transformations` and the mismatch setting come from**

Code that works with preserved thinking on the Claude API may need two abilities. One is controlling the result when a returned thinking block no longer matches the `system`, `tools`, and messages before it, a failure of the prefix check. The other is reading a report about the blocks in the response. The control is the request setting `thinking.block_binding.prefix_mismatch_behavior`, and the report is the `input_transformations` array. Both are in beta, and a single header adds them: `thinking-binding-controls-2026-08-01`.